Custom deployments in Microsoft Foundry are Claude deployments that you name yourself in the Foundry portal to manage different configurations, versions or rate limits. Without a custom name, a deployment takes the model ID, such as `claude-opus-5` for Claude Opus 5. API requests must use the deployment name, even when it differs from the model ID. In Anthropic's Python SDK:

```python
import os
from anthropic import AnthropicFoundry

client = AnthropicFoundry(
    api_key=os.environ.get("ANTHROPIC_FOUNDRY_API_KEY"),
    resource="example-resource",
)

message = client.messages.create(
    model="my-claude-deployment",  # deployment name
    max_tokens=1024,
    messages=[{"role": "user", "content": "Hello!"}],
)
print(message.content)
```